A recruiting tool asks Claude to open a careers page and list the open roles. The first reply holds no list, only a stop and some structured blocks, and the developer needs to know how to route them to the code that controls her browser.

This is the normal shape of a call to the browser use tool (`browser_toolset_20260801`) on the Messages API. The response ends with `stop_reason: "tool_use"` and carries one or more `tool_use` blocks. Each block names a member tool, one of the toolset's individual actions, in `name`, and carries `"toolset_name": "browser"`:

```json
{
  "type": "tool_use",
  "id": "toolu_01NRLabsLyVHZPKxbKvkfSMn",
  "name": "navigate",
  "toolset_name": "browser",
  "input": { "url": "https://example.com/docs" }
}
```

Her code can use `toolset_name` to recognize a browser call and `name` to pick the action. It should go through every block, since a single response can hold both `navigate` and `read_page`.